**Our plugin currently inherits its marketplace's default. If I write that very same value to the `organization` target, it's a no-op and inheritance carries on, right?**

It isn't a no-op. In the Plugins API for Claude Enterprise organizations, a write to `POST /v1/organizations/plugins/{plugin_id}/installation_settings/organization` stops the Plugin from inheriting its marketplace's default, and this happens even when the `installation_preference` you send equals that default. From then on the Plugin holds an organization-wide setting of its own. The rule that a repeated value changes nothing applies only to a value the target already holds of its own, and an inherited default doesn't count as one. If you want the Plugin to keep inheriting, don't write to the `organization` target.